**Q: I only use the Messages API. MCP tunnels are exclusive to Claude Managed Agents, aren't they?**

They aren't exclusive. Anthropic's MCP tunnels, which let agents reach Model Context Protocol (MCP) servers inside a private network without exposing them to the public internet, are supported in both Claude Managed Agents and the Messages API. Two conditions affect how you get started. Tunnels are managed from the Claude Console by organization admins, so that role is the one that handles them. They were also announced as a research preview at Code w/ Claude London 2026, and access is by request.